`/campaign-report` and `/weekly-digest` are two slash commands in the ActiveCampaign plugin for Claude. The first, `/campaign-report`, generates a performance report for recent email campaigns, with metrics, trends and recommendations. The second, `/weekly-digest`, generates a weekly marketing digest that summarizes activity across campaigns, automations, contacts and deals.